Create once, then send every time: that is the pattern for telling Anthropic which of your customers a Claude API request is for. Anthropic issues an opaque identifier that carries none of the details you gave about the customer, and you attach it to all requests you make on that customer's behalf. The identifier is the `uprof_` ID of a user profile, returned when you call `POST /v1/user_profiles`.